**`runner.defer_tool_call()` and `runner.deferred_tool_calls`**

`runner.defer_tool_call()` belongs to the Anthropic Python SDK tool runner created by `client.beta.messages.tool_runner()` with `run_tools_eagerly=True` and `stream=True`, the mode in which tools run while the reply streams. Pass it a call when you see the call; the call has not run yet, and the runner holds it until your loop body ends. `runner.deferred_tool_calls` lists the held calls, so read it once the stream has ended.

```python
for stream in runner:
    for event in stream:
        if event.type == "content_block_start" and event.content_block.type == "tool_use":
            runner.defer_tool_call(event.content_block)

    held = runner.deferred_tool_calls
```